Email Marketing for GoHighLevel is a MakeBox plugin that appears in the Claude marketplace on claude.com. With it, a user can write a newsletter or campaign email and preview how it will look in the inbox. The email is saved as a draft in GoHighLevel, and scheduling happens only after the user says yes. Afterward, the plugin reports how many people opened, clicked, unsubscribed or were not reached.